On-demand compaction reports a missing summary through `stop_reason`. For this Claude API beta (`compact-2026-09-04`), a 200 with empty `content` carries one of these values:

- `max_tokens`: the summary was cut off
- `model_context_window_exceeded`: there was no room for the summarization prompt
- `refusal`
- `tool_use`
- `end_turn`: no text was produced

The application can resend with more room or with fewer messages, as the value suggests, or carry on without a summary.